Removing a single built-in tool from an agent costs one small JSON object. The object identifies the tool and states that it is off:

```json
{ "name": "web_fetch", "enabled": false }
```

In Claude Managed Agents, which uses the beta header `managed-agents-2026-04-01`, this object goes inside the toolset entry whose `type` is `agent_toolset_20260401`, part of the `tools` array on `POST /v1/agents`. Putting `bash` or `web_search` in place of `web_fetch` disables that tool instead. The array that collects these objects is called `configs`.